**Parallel tool execution in the Claude Agent SDK**

Parallel tool execution applies when Claude requests several tool calls in a single turn, meaning one pass through the agent loop. Both the Python and TypeScript Claude Agent SDKs then choose concurrent or sequential execution depending on the tool. Read-only tools, like `Read`, `Glob`, `Grep` and MCP tools marked as read-only, can run concurrently. Tools that modify state, like `Edit`, `Write` and `Bash`, run sequentially to avoid conflicts.